Creating Zoom tokens in several environments, such as dev, stage and prod, or under several accounts leads to mixups over which token belongs where. Someone helping to debug a Zoom REST API failure should therefore request the type of OAuth app, the human-readable account id and the exact endpoint the call is hitting. These three questions make up the step for confirming a token's account and app, which closes the Token + Scope Playbook of the partner-built Zoom plugin for Claude.